**`historySearch:cycleScope` in Claude Code**

`historySearch:cycleScope` is an action in Claude Code's `HistorySearch` keybinding context that cycles the scope of a history search between session, project and everywhere. Its default key is Ctrl+S. It takes effect only in fullscreen rendering, where `Ctrl+R` opens a search dialog instead of the classic renderer's inline search. Inside that dialog, `Enter` or `Tab` places the highlighted match in the prompt input, and `Esc` cancels.